**Who can see a newly built dashboard?**

A person who has just asked Claude for a dashboard of this quarter's revenue by region is, at that point, its only audience. The same holds for a data story or a narrated short video, because everything made with Claude Data on Pro, Max, Ultra, Team, and Enterprise plans starts out private to its creator. Changing that takes two steps: open the item, then click the button labeled "Share."